# Editor's corrections to a draft wiki page on EFS buckets

These notes correct an internal draft about our Cloud Storage bucket for Enterprise Frontier Safeguards (EFS), a beta feature whose customer-owned storage option holds Sealed Safety Data in our own cloud account.

**Draft:** "Check the status by querying the bucket."
**Correction:** The status belongs to the External Storage, Anthropic's record of the bucket in the Admin API. Replace the sentence with this Python example:

```python
client = anthropic.Anthropic()

storage = client.beta.organization.external_storage.retrieve(
    "estrg_01SDCCSbTxrXDpWc1phhtcfK"
)

print(f"status: {storage.status.type}")
```

List the four possible values: `pending_configuration`, `available`, `active`, and `draining`.

**Draft:** "`active` means data is flowing."
**Correction:** Remove this. The `active` status can show before any object arrives in the bucket.

**Draft:** "The list call returns every bucket, oldest first."
**Correction:** `GET /v1/organizations/external_storage` is paginated and sorted newest first. A page has 20 results unless `?limit=` is passed, and the maximum is 1,000. The next page is requested by sending the response's `next_page` as `?page=`.

**Draft:** "Safety Case reviewers need read access to `review-cases/`."
**Correction:** That is one folder of five. Reviewing takes list and read access to `transcripts/`, `review-cases/`, `review-summaries/`, `review-notices/`, and `review-responses/` in our organization's folder, and read access should go no further.

**Draft:** "Responders need write access to the review folders."
**Correction:** Too broad. Responding adds only the ability to create files under `review-responses/`, and create access should be limited to that folder.